**`always_ask` for relayed end-user input in Claude Managed Agents**

`always_ask` is the Claude Managed Agents permission policy that pauses a tool call until the client sends a `user.tool_confirmation` event. Put it on tools you would not let an end user run without review when you relay that user's untrusted input. Under `auto`, where the server evaluates each call, text relayed in a `user.message` event or a `user.define_outcome` description is read as your intent and can get a call allowed. This `configs` entry protects `bash`:

```json
{ "name": "bash", "permission_policy": { "type": "always_ask" } }
```